**Q: When an OpenShell 0.1.2 policy blocks a request, I believe curl errors out right away rather than getting a 403 back. Have I got that right?**

Yes. Running the openshell-policy reference from anthropics/claude-quickstarts end to end on OpenShell 0.1.2's docker driver settled that policy denials fail fast, as `curl: (7)`, and show up neither as a 403 nor as a hang. The same run settled two other points. The gateway's ports are unreachable from inside a sandbox. And the six worker routes in `base.yaml`, the reference's base policy, serve a Claude Managed Agents session that has no skills or memory store; the base policy has no routes for those features.